A small game studio wants Claude to click through its desktop level editor each night and confirm that menus open. The lead engineer prefers to own the plumbing and asks what has to be built.

The fit is the computer use tool, declared in Claude API requests as `computer_toolset_20260801`. It is a client toolset: Claude asks for actions, and the studio's application performs them. Implementing it by hand takes four steps:

1. Set up a computing environment, meaning a virtual or existing display.
2. Implement action handlers, functions for each action Claude might request, such as `screenshot` or `left_click`.
3. Process Claude's tool calls by extracting them from each response and running them.
4. Implement the agent loop, which sends results back and repeats until Claude returns no member tool calls.

The Python and TypeScript SDKs also offer a computer toolset class, in beta, as a starting point.